**Cmd+Q after a microphone permission reset**

Cmd+Q quits a macOS app completely, and it is a required step after you reset a terminal's microphone permission with `tccutil reset Microphone <bundle-id>` for Claude Code voice dictation. Closing the terminal's windows is not enough. macOS won't re-prompt a process that is already running, so the terminal app has to be quit and then opened again. After the relaunch, start Claude Code and run `/voice` to receive the microphone prompt.